Every Friday, a tech lead at a drone-mapping company runs a homemade script over the team's git history to guess how much work came from Claude Code. The script cannot tell how often engineers accepted Claude Code's tool suggestions, and it knows nothing about spending.

The company uses the Claude Platform, so the Claude Code Analytics API can replace the guesswork. It is part of the Admin API, is called with a Console Admin API key, and reports daily Claude Code productivity metrics for each user:

- sessions
- lines of code
- commits
- pull requests
- tool acceptance
- estimated cost by model

Because the figures are daily and per user, the lead can add them up for a Friday view. The cost figure is an estimate, broken down by model, and should be labeled that way in the report.